Marco leads the front end for a travel booking site. His team told the assistant to wrap itineraries in homemade tags, which the browser parses into cards, and things have grown shaky as card types multiply. Anthropic's "A guide to the anatomy of effective commerce agents" (September 2, 2026) describes this situation. Most commerce agent responses are UI components rather than prose, such as a carousel, itinerary, seat map or chart, and custom tags stop working as the surface grows.

The guide gives three reasons. The model is less well trained on custom markup than on tool calls, so reliability drops as nested components are added. Tag definitions live in the system prompt, so each new component bloats context and each edit risks regressions. Past conversations are stored in a format only the custom parser can read. The recommended alternative is making each component a tool.